A cleanup job that finds old message batches and removes them on Claude Platform on AWS uses two routes, `GET /v1/messages/batches` and `DELETE /v1/messages/batches/{id}`. Its IAM policy therefore needs `ListBatchInferences` and `DeleteBatchInference` from the `aws-external-anthropic` namespace. Those two do not let the job submit a batch with `POST /v1/messages/batches`, which takes `CreateBatchInference`, or cancel one with `POST /v1/messages/batches/{id}/cancel`, which takes `CancelBatchInference`. Each of these batch operations is logged by CloudTrail as a Data event.